PR Review Toolkit is a plugin of pull request review agents in Anthropic's `claude-plugins-official` repository. Its README addresses the case "Agent Analyzing Wrong Files", where an agent reviews too much or looks at the wrong files. The suggested fixes are to specify which files to focus on, to reference the PR number or branch, or to mention "recent changes" or "git diff" in the request.